**Logo uploads and removals under invoiced billing**

The logo of a live Linked billing app saves by itself when the owner's organization has invoiced billing. Uploading a logo saves the change at that moment, and so does removing one. No confirmation, domain check or Anthropic review comes afterward. Invoiced billing applies to organizations that receive Anthropic invoices for API usage and don't purchase prepaid credits. Linked billing is a Claude Platform OAuth feature and is in beta.